**Q: What is Omni Analytics in the Claude marketplace?**

Omni Analytics is a plugin listed in the Claude marketplace on claude.com. Its one-line description reads "Ask questions about your business through Omni's semantic model," and that sums up its purpose: you put business questions to Claude, and they go through Omni's semantic model. The marketplace page has an "Add to Claude" button and lists 24 tools, among them `askOmni`, `getData` and `runQuery`. Beyond answering questions, the Omni Analytics listing says the plugin also covers exploring content your team already built, building new dashboards and custom apps, and setting up schedules and routines.